**Can a beta user message carry `clear_at`? And isn't `content` always there?**

Anthropic Python SDK v2, working with `BetaMessageParam`. The type checker disagrees with me on both points.

**Answer:** The checker is right both times, and both are type-checking changes specific to `BetaMessageParam`. In v2, `clear_at` and `output_config` are keys of `BetaSystemMessageParam` only, so a user or assistant message can't have them. `content` is optional in `BetaSystemMessageParam`, and because a `BetaMessageParam` might be a system message, pyright reports `message["content"]`. Either read it with `get`, or rule out the system role first:

```python
content = message.get("content")

if message["role"] != "system":
    content = message["content"]
```